**Two mistakes in offline and batch transcription on Zoom**

Batch transcription jobs can fail because their S3 credentials have expired. Offline archive transcription can go wrong earlier, at the design stage, when RTMS is chosen even though RTMS is the option for live media streams and background S3 archive transcription belongs to Scribe. Both problems are named as common failure points for Zoom AI Services Scribe in the Scribe Transcription Pipeline use case of the Zoom plugin for Claude.